Users of Claude's Regulatory Legal plugin who work across several clients or matters have a skill intended for that situation. With it they can create a workspace for a matter, list the existing ones, switch between them, close one, or detach the active matter, an option the marketplace listing marks as practice-level. The name of this skill is `matter-workspace`.